Near a release deadline, Yuki types `/model <name>` in Claude Code with a model she uses often and gets a line she hasn't seen before:

```text
API error: 429 <the server's explanation> · model not changed
```

She isn't sure which model is now answering her.

Claude Code sends a minimal request to verify a picked model, and the API refused it. This general wording covers refusals whose reason has no message of its own, such as a rate limit or a server error. It appears when a model is picked with `/model <name>` or when an app connected to the session requests the switch.

The middle of the line gives the HTTP status (429 here) and the server's own explanation. The ending settles Yuki's question: the session keeps its current model.